`FoundryBackend` reports the destination of its requests through `baseUrl()` in the Claude API Java SDK release for API version `2026-10-21`. The returned URL has one of two origins: it is the base URL you set, or it is the one built from the resource. It ends in `/anthropic`. The v2 method `getBaseUrl()` has been removed from this class.

```java
// backend is a FoundryBackend

// v2
backend.getBaseUrl();

// Release for 2026-10-21
backend.baseUrl();
```